**Q: I assume hookify needs some third-party Python packages installed before it works. Which ones? And what license is it under?**

It needs none. The hookify plugin in Anthropic's claude-plugins-official repository, which turns markdown rule files into hooks, has no external dependencies because it uses only the Python standard library (stdlib). Its requirement is Python 3.7+, meaning version 3.7 or later. Running this command shows whether Python 3 is available and which version it is:

```bash
python3 --version
```

As for licensing, hookify is released under the MIT License.